The results file for a meal-kit company's email-reply evaluation has 300 rows, one per test case, and nothing in it looks unusual. The charges for the run suggest that more than 300 requests went to the Claude API, and the developer cannot tell which cases needed extra tries.

The missing piece is an attempt count on every result row. When the runner retries a transient error such as a 429 or 529, it should record how many attempts that row took. This serves two purposes. The gap between "attempts run" and "attempts scored" becomes visible in the data itself, where previously only the bill revealed it. The count also lets the developer exclude retries from latency, so that a prompt variant which happened to hit more transient errors does not appear slower than its rival.